Two companies merged, and the combined engineering team wants to resume the acquired firm's saved garden-advice chats using the parent company's API account. The chats were produced on Claude Fable 5.2 and stored with their `thinking` blocks, which hold the model's earlier reasoning.

Replaying them through an unrelated account loses that reasoning. When a request contains Claude Fable 5.2 thinking blocks that another account produced, the API drops those blocks.

To keep them, each stored conversation has to be replayed through the account that produced it, or through an account linked to that one. In practice, the team can record the originating account beside every saved chat and route the replay accordingly. The same rule covers Claude Mythos 5.2 thinking blocks.